**Claude Opus 5 compared with Claude Fable 5 and Claude Opus 4.8**

Anthropic introduced Claude Opus 5 (`claude-opus-5`) by measuring it against two other models, Claude Fable 5 and Claude Opus 4.8.

**Against Claude Fable 5.** Anthropic's claim is that Opus 5, which it describes as thoughtful and proactive, comes close to the frontier intelligence of Fable 5 while costing half as much.

**Against Claude Opus 4.8.** The two models have the same price. Input to Opus 5 costs $5 per million tokens and output costs $25 per million tokens, which are also the Opus 4.8 rates.

The same price does not mean that the same code works. Opus 5 has thinking, the model's reasoning step before it answers, switched on by default, and its effort setting decides whether thinking can be switched off. This setting is accepted only at effort levels up to `high`:

```
thinking: {"type": "disabled"}
```

Sent to Opus 5 at effort `xhigh` or `max`, it fails with a 400 error. Anthropic warns that this breaks code written for Opus 4.8.

**All three together.** Anthropic's changelog entry for Opus 5 included a chart of reasoning pass rate. At the same cost per task, the chart placed Opus 5 above both Fable 5 and Opus 4.8. That result is tied to equal cost per task; Anthropic's broader description remains that Opus 5 gets close to Fable 5's intelligence.